A release manager at a robotics firm wants every engineer on the same tested build of their terminal coding assistant. She assumed that routing everyone through the company's central server would control versions, yet she finds no sign of update traffic on that server.

In a Claude apps gateway deployment, Claude Code client update checks are separate from gateway traffic. Version control on the laptops takes two steps. First, she pins versions through her own distribution, meaning whatever channel the firm uses to install software. Second, she blocks the CLI's updates by setting the `DISABLE_UPDATES` variable to `1`:

```
DISABLE_UPDATES=1
```

The gateway's own version is a different matter. It is pinned in the organization's container image and changes only when someone updates that pin and redeploys.